**Prefix check failures beyond `system`, `tools`, and trimming**

Prefix check failures on Claude models with preserved thinking, such as Claude Sonnet 5.6, don't come only from rebuilt system prompts, edited tools, or shortened history. Skipping thinking blocks whose text is empty is another cause, and so is rebuilding a saved conversation. Each has its own fix. The check examines the thinking blocks a request sends back and the content before them; append-only practice calls for returning each assistant turn exactly as the API gave it, empty thinking blocks included.